# Design note: three orchestrator alerts and their responses

This note covers alerts for the orchestrator of a Claude Code self-hosted environment, the process that starts runners as sessions queue. The feature is in public beta on Team and Enterprise plans.

```yaml
- alert: OrchestratorSecretExpiring
  expr: claude_code_self_hosted_orchestrator_environment_secret_expiration_timestamp_seconds - time() < 604800
- alert: OrchestratorSessionsBlocked
  expr: claude_code_self_hosted_orchestrator_queue_circuit_broken_sessions > 0
- alert: OrchestratorScmConnectorDown
  expr: claude_code_self_hosted_orchestrator_scm_connector_connected == 0
```

**Secret expiry.** The metric is a Unix timestamp and needs Claude Code v2.1.346 or later. The seven-day lead time is our choice. Missing the deadline is costly, because Anthropic refuses the orchestrator's polls and the process exits. The response is to write a new secret into the orchestrator's `--environment-secret-file`. From v2.1.347, the running process adopts it and logs `holds a new environment secret`. A restart is still required on earlier versions, and also when the secret comes from a variable or a Kubernetes `subPath` mount.

**Blocked sessions.** Any value above zero deserves attention. Repairing the fault doesn't end this alert, since each session remains blocked until a user sends it a new message or an Owner retries it from the environment's **Activity** tab. The on-call instructions therefore include that retry.

**SCM connector.** This component proxies HTTP requests to the configured SCM host. Its gauge is `1` with the WebSocket open and `0` during dialing or backoff. The rule can't fire on an orchestrator started without `--scm-connector-host`, because the series is absent there. So is `claude_code_self_hosted_orchestrator_scm_connector_requests_forwarded_total`, the cumulative count of proxied requests, which we graph beside the gauge.